`/currency-context` is one of six slash commands in the FXMacroData plugin for Claude, a marketplace plugin for economic and foreign exchange data. The command researches currency history, and it does not treat that history alone. It places it alongside four other kinds of context, which the plugin's listing gives as policy, curves, positioning and commodities.